All day, a developer iterates on a stargazing app in the Simulator, and he has just switched it to keyless access to the Claude API. Now the constellation explanations never load there.

The cause is a hardware requirement of App Attest, the method that lets a genuine iOS or macOS app obtain short-lived Claude API tokens without shipping a key. App Attest requires a physical device. The Simulator cannot perform it, and neither can hardware without a Secure Enclave.

While he develops in the Simulator, the app should authenticate with an API key instead. To exercise App Attest itself, he runs the app on a physical device that has a Secure Enclave. App Attest is used through the Claude for Foundation Models Swift package, which is in beta and requires the OS 27 betas.